`thinking.block_binding.prefix_mismatch_behavior` is a beta Claude API setting that can replace the prefix check 400 error on Claude Fable 5.2 and Claude Mythos 5.2. That error occurs when content before a thinking block has changed. Send the `thinking-binding-controls-2026-08-01` beta header and set the field to `"drop_block"`, and the API drops the affected thinking blocks and continues:

```json
{
  "thinking": {
    "block_binding": {
      "prefix_mismatch_behavior": "drop_block"
    }
  }
}
```

Each dropped block then appears in the response's top-level `input_transformations` array.